A hand-written Python loop on the Messages API leaves its `while True` block by inspecting each response:

```python
if response.stop_reason == "end_turn":
    break
```

When the agent moves to Claude Managed Agents (beta), the client reads a stream of session events instead of calling the Messages API, so the check changes. The session announces that the agent has run out of things to do, and the client stops reading when an event's `type` equals `session.status_idle`.